**My system prompt is a tidy list of do's and don'ts. A teammate wants a reason next to each one. Isn't that just padding?**

Your teammate has the better approach. For current Claude models (Claude 4.6 and later models, and Claude Haiku 4.5), the context or motivation behind an instruction carries information that the bare rule doesn't. Explaining why a behavior is important tells Claude more about your goals, which can help it deliver more targeted responses. Claude can also generalize from the explanation, so the reason conveys the purpose that the rule serves. For example, "Keep replies under three sentences" states only a limit, while "Replies appear in a small chat bubble, so keep them under three sentences" also tells Claude what the limit is for.